An organization on the Claude Team plan whose owners have not changed the publishing setting for skills and plugins starts with a default value. Of the three choices in admin settings on claude.ai (Open, Requires review, or Off), Anthropic's changelog says publishing to the organization's library is Open by default on the Team plan.